**Server errors and 429s are temporary by definition, so retrying a project delete on them is always right, isn't it?**

Not with this endpoint. When the Compliance API's Delete project call targets a claude.ai project in the new projects experience, the status code alone doesn't settle the question. Look for the `x-should-retry: false` response header first. If it is there, don't repeat the call, whether the status is a 5xx or a 429. Only when the header is absent do you retry: with backoff for a 5xx, and after at least `retry-after` seconds for a 429. Should you stop without ever getting a 200, call Get project details with a key that has the read scope and covers the project's organization. If it returns the project, the project is not deleted yet.